**New to running the Claude apps gateway. Where do its logs end up, and why are some lines JSON while others are plain text?**

Look at stderr, where the Claude apps gateway writes two separate streams.

The first is audit events. Each security-relevant event becomes one single-line JSON record, and you collect them by piping stderr to your log aggregator.

The second is operational logs. These are human-readable lines prefixed with `[gateway]`, covering boot, warnings, and upstream errors. If your collector reads log levels from a JSON field, setting `CLAUDE_GATEWAY_LOG_FORMAT=json` turns each operational line into a JSON object, which requires Claude Code v2.1.319 or later on the gateway server.